# Tutorial: trying out a deployment with the schedule held back

A manual run lets you see a scheduled deployment work before you trust its cron schedule. This tutorial uses the Python SDK with Claude Managed Agents (beta) and assumes that `deployment` already exists.

**1. Hold the schedule.** Pausing blocks scheduled triggers from now on and sets `paused_reason` to `{"type": "manual"}`. Any session that an earlier run started carries on.

```python
client.beta.deployments.pause(deployment.id)
```

**2. Fire one run by hand.** The `run` endpoint remains available during a pause. It creates a session at once and writes a deployment run, the record of the attempt, whose `trigger_context.type` is `"manual"`.

```python
run = client.beta.deployments.run(deployment.id)
```

**3. Look at the results.**

```python
for run in client.beta.deployment_runs.list(
    deployment_id=deployment.id,
):
    print(run.created_at, run.session_id or run.error.type)
```

If the deployment has async tools enabled and a run's session can't use them, that run fails with `session_creation_rejected_error`. This failure does not pause a deployment, so a live schedule could go on producing it. When it keeps recurring, switch async tools off:

```python
client.beta.deployments.update(
    deployment.id,
    async_tools={"type": "disabled"},
)
```

**4. Release the schedule.**

```python
client.beta.deployments.unpause(deployment.id)
```

Unpausing clears `paused_reason` and resumes at the next scheduled occurrence. Occurrences that passed during your testing are skipped rather than replayed. If one of them mattered, trigger a manual run to do that work.